**Q: Where do I put rules like "check with our policy before acting on an event"? And which policy language does MCP Events use?**

The rules belong in the client, in the gap between an event arriving and the resulting action running. SEP-3415 (the MCP Events extension, created 2026-10-05) says clients SHOULD support policy evaluation between event receipt and action execution. As for the language, the extension doesn't define one. It treats the policy language as an application concern and not a protocol concern, so choosing how to express and evaluate the rules is up to your application.